**Q: Do only agents showing `paused` go on my re-pause list for a self-hosted Claude Managed Agents database restore, or the half-paused ones too?**

Both. Note every agent whose `status.type` is `pausing` or `paused`. As an administrator, read all pages of this listing before the restore:

```
GET /v1/agents?include_archived=true
```

On Kubernetes, read it once more just before stopping the servers. After the restore, pause each noted agent again.

If you could only read the list after restoring, it lacks pauses made since the backup. In that case note the `pausing` and `paused` agents anyway, then pause every agent, archived ones included. Unpause an agent that you didn't note only when you're sure it wasn't paused before the restore.